**When a project's row looks too small**

Older months can show very little cost beside each claude.ai project, because most usage from before project reporting reached your organization isn't assigned to any project. Research runs in claude.ai add to the same gap, since part of each run's cost is also left unassigned. The Usage and Cost Analytics API reports these amounts, among others, as cost under no project, marked `null`. This holds for the beta reports by project and project tag that Claude Enterprise organizations with access to project tags can request.